A subtitle-production tool streams Claude's first pass to an editor's screen. When the output is cut off, the developer wants a background job to finish it without streaming, with a larger output cap and a different service tier.

Resumable Messages (beta, header `resumption-2026-10-08`) on the Claude API permits all three changes. Besides the appended blocks and the resumption token, a resuming request, the one that continues the stopped turn, may change only:

- `max_tokens`, `stream`, `server_timeout_minutes`, `service_tier` and `thread`
- `cache_control`, except the top-level value on a thread continue request
- the `thinking.block_binding` setting
- the authorization tokens in `mcp_servers`

One of these carries a risk. If a change to a field such as `thinking.block_binding` alters the blocks Claude sees, and the token came from a `max_tokens` or server timeout stop, the request returns `resumption_request_changed`.